**How can I tell which skills ended up in the plugin version I just uploaded?**

Look at `components` in the response. The Create Plugin Version endpoint, part of the Claude API's Plugins API for Claude Enterprise organizations, returns a PluginVersion object whose `components` array says what the version contains. A sample response includes one entry with `description`, `name` and `type`:

```json
"components": [
  {
    "description": "description",
    "name": "review-pr",
    "type": "skill"
  }
]
```

That entry describes a component named `review-pr` whose type is `skill`. The field can also be null, which means the version's contents were not enumerated. A script that loops over `components` should therefore check for null first.